The `networkPolicy.egress.mcpServers` list in the Claude Enterprise MCP tunnel Helm chart changes behavior with its first entry. With the chart's egress policy on, a default rule allows all pods in the release's namespace, and that rule ends as soon as the list gains one entry. If the list is empty when you add a server, add your other MCP servers in the same edit.